**Q: Our collector bumps `created_at.gte` to the newest timestamp it has seen and sends no type filter to the Compliance API Activity Feed. Complete coverage of Security posture activities, correct?**

No. Reading every type means these activities are included in your query, but asking only for newer activities still loses the late ones. A Security posture activity (`org_security_control_attestation_updated`) can become queryable later than the feed's usual 1-minute indexing lag, carrying a `created_at` that is already in the past. If your `created_at.gte` has moved beyond that timestamp, no later request returns the activity. A forward-only cursor has the same gap.

Close it by re-reading time you have already covered: a 4-hour look-back window on every run and a 15-day window once a day, dropping any activity whose `id` you already stored.